**Showing only the files from one agent run**

A market-research product runs a separate Managed Agents session for each report. The developer wants a panel that shows the files from a single run, and he currently keeps his own database table that maps files to runs.

The Files API has a filter for this: `scope_id`. Under a Managed Agents beta header, `scope_id` limits a file list to the files of one session. The header is the condition for using it.

Because `scope_id` is a Files feature in beta, SDK code reaches it through the Files beta namespace. In Python or TypeScript, he lists files with `client.beta.files` and supplies the Managed Agents beta in `betas`. A C# or Go service would use `client.Beta.Files` with `Betas`, and Java would use `client.beta().files()` with `.addBeta()`.